Get Slack Workspace, the Claude API's beta Claude Tag endpoint at `GET /v1/organizations/claude_tag/slack_workspaces/{id}`, accepts `include_inherited=true`. With it, `settings` holds what applies in the workspace once the organization's Slack defaults are taken into account, instead of only what the workspace stores. Should a settings level be unreadable, the request fails with 503 rather than resolve against that level.